Signed in successfully, yet unsure whether your Claude Managed Agents (beta) code is using that sign-in? After `ant auth login`, nothing more is needed for the Claude SDK or the `ant` CLI to use the resulting credentials, with one condition. An environment variable can switch off that automatic behavior simply by being set in your shell, and the variable to look for is `ANTHROPIC_API_KEY`.